**The Operations Plugin in Claude Cowork and Vendor Renewals**

The Operations plugin for Claude Cowork is built for optimizing business operations and keeping an organization running efficiently. Its scope covers five areas: vendor management, process documentation, change management, capacity planning and compliance tracking. The plugin ships with skills, which are invoked by a name that begins with a slash.

Two of those skills bear on vendor work. The first, `/vendor-review`, evaluates a vendor and delivers a cost analysis, a risk assessment and a recommendation. It comes already structured for renewal preparation: it can diff two versions of a contract into a redline table, meaning a table of what changed between them, and it can turn usage data and comparables (comparable quotes) into negotiating leverage. The second, `/risk-assessment`, is aimed at operational risks, which it identifies, assesses and helps mitigate.

Claude Academy puts the plugin to work in a use case titled "Prep the vendor negotiation." It is an Operations task in Claude Cowork that takes about 10 minutes. Starting from a vendor's contract and its renewal proposal, the task yields talking points, leverage and a redline summary to bring to the renewal call.

Installing the plugin is not a prerequisite for that task. In organizations where an admin manages plugins, the Operations plugin may not be available yet. A user in that position skips the plugin step and pastes the negotiation prompt into Cowork directly, because the prompt works without the plugin.